After moving his team's Claude Code setup to Microsoft Foundry, Idris expected no more calls to Anthropic. His proxy log still shows `api.anthropic.com` whenever Claude fetches a web page.

With Amazon Bedrock, Google Cloud's Agent Platform, Microsoft Foundry, or a signed-in Claude apps gateway session, Claude Code sends model traffic and authentication to the provider or gateway. They don't go to `api.anthropic.com`, `claude.ai`, or `platform.claude.com`. The exception is the WebFetch tool, which fetches web content and still calls `api.anthropic.com` for its domain safety check.

Idris has two options. He can keep `api.anthropic.com` on the allowlist so that the check goes through, or he can skip the check in Claude Code's settings:

```json
{
  "skipWebFetchPreflight": true
}
```